Elena, a freelance developer, is evaluating a prompt that asks Claude to solve small coding tasks. The prompt only says "solve the task," and her automated syntax scores are lower than she would like. Reading the outputs, she finds explanatory text mixed in with the code.

Her check is a code grader, the part of a prompt evaluation that tests whether output contains only the requested format (Python, JSON, or regex) and whether it parses. The way to get better results from it is to make the evaluated prompt's instructions more specific. Elena adds two lines:

```
* Respond only with Python, JSON, or a plain Regex
* Do not add any comments or commentary or explanation
```

The first line names the permitted output types, and the second rules out extra text. She then reruns the evaluation and compares the score with the previous run.